An engineer building a remote sales-demo tool wants a presenter to click a button and show prospects what is on his computer. He already has a Zoom Video SDK for Web `client` object and needs the smallest working version.

Three steps do it, according to the screen-share guide in the partner-built Zoom plugin of Anthropic's knowledge-work-plugins repository. First, get the media stream from the client, since the sharing methods live on that stream. Second, provide a canvas or video element where the share preview will be rendered. Third, pass that element to `startShareScreen` and await the call.

```javascript
const stream = client.getMediaStream();
const shareCanvas = document.getElementById('share-canvas');
await stream.startShareScreen(shareCanvas);
```

This covers the sending side only. Viewing another person's share is a separate operation with its own methods, `startShareView` and `attachShareView`.